**Setting a deadline for acknowledgment**

A claim on a work item does not have to hold forever when the acknowledgment never follows. In self-hosted Claude Managed Agents (beta) environments, the SDK work poller can take back items that stayed unacknowledged through a window you choose. Express the window in milliseconds and give it to the poller through `reclaim_older_than_ms`, which TypeScript writes as `reclaimOlderThanMs` and Go as `ReclaimOlderThanMs`.